Forum threads and secondhand summaries are all that the maker of an amateur-astronomy question bot has gathered so far. He picked Claude Opus 5 for the bot and is curious how Anthropic checked the model for harmful behavior, but the posts he finds contradict one another and rarely say which model version they mean.

Anthropic's own write-up is the Claude Opus 5 system card, at https://www.anthropic.com/claude-opus-5-system-card. A system card is the document that reports a model's safety evaluations, and this one is about Claude Opus 5 specifically, the model that the Claude API identifies as `claude-opus-5`. It also covers the deployment decisions made for that model. Claude Opus 5 is a legacy model and Claude Opus 5.6 is the current Opus model, so he should keep in mind that this address covers Claude Opus 5, the version his bot runs on.